The primary owner of a theatre company's Claude Enterprise organization has a list of permissions from a developer and no idea where to click. The developer's box-office staffing tool needs an Enterprise Admin API key, the credential that lets a program manage the organization within the scopes it is given.

She signs in to claude.ai and opens the API settings page at https://claude.ai/admin-settings/api-access, which is also reachable as **API** under **Organization settings**. In the **Keys** section she clicks **Create key**, types a name, and selects each scope on the developer's list, since scopes can't be added later. Clicking **Create** finishes the job for most keys. One scope adds a step: when `delete:compliance_user_data` is selected, she must also click **Confirm and create key**. The secret then appears once, and she copies it into the company's secrets manager.